`GET /v1/user_profiles/{id}` retrieves a user profile on Claude Platform, but it has a blind spot for customers who apply to Anthropic for Enterprise Frontier Safeguards (EFS). If Anthropic declines the application, the response might not show it. A platform checking the `storage`, `cmek` and `human_review_exemption` feature statuses therefore can't count on the profile to report bad news, and it should ask the customer where the application stands.